Platypus, imported as `reportlab.platypus`, is the part of reportlab that the research-agent `pdf` skill (anthropics/claude-agent-sdk-demos) uses for multi-page PDFs. A `SimpleDocTemplate("report.pdf", pagesize=letter)` defines the document, and `getSampleStyleSheet()` supplies styles such as `'Title'`, `'Normal'` and `'Heading1'`. Content goes into a list named `story` as `Paragraph`, `Spacer` and `PageBreak` elements, and `doc.build(story)` produces the file.

```python
from reportlab.lib.pagesizes import letter
from reportlab.platypus import SimpleDocTemplate, Paragraph, Spacer, PageBreak
from reportlab.lib.styles import getSampleStyleSheet

doc = SimpleDocTemplate("report.pdf", pagesize=letter)
styles = getSampleStyleSheet()
story = []

story.append(Paragraph("Report Title", styles['Title']))
story.append(Spacer(1, 12))
story.append(PageBreak())
story.append(Paragraph("Page 2", styles['Heading1']))
story.append(Paragraph("Content for page 2", styles['Normal']))

doc.build(story)
```